A vendor sells a proposal-drafting tool that customers deploy on different clouds. Claude passes each draft to a tool as one long argument, and users want to watch it appear. The team needs an approach that works wherever a customer reaches Claude.

Fine-grained tool streaming covers this by sending tool input as Claude generates it, without server-side buffering or JSON validation. It is available through the Messages API, for all models, on these platforms:

- Claude API
- Amazon Bedrock
- Amazon Bedrock (bedrock-runtime)
- Claude Platform on AWS
- Claude Models on Google Cloud (Anthropic managed)
- Claude Models on Google Cloud (Google managed)
- Microsoft Foundry

The team sets `eager_input_streaming` to `true` on its user-defined drafting tool and enables streaming on the request. Its client joins the `partial_json` fragments and checks that they parse before running the tool.